**Step-up authorization in the MCP Inspector**

Step-up authorization is what the MCP Inspector does when a request to an MCP server needs OAuth scopes that the current token does not carry. The Inspector re-authorizes for the union of the scopes it already holds and the scopes the request requires. As a result, the new token covers everything the old token did plus the newly required scopes. The connection stays open while this happens.